Lucía wanted to sign in to an MCP server from a Claude Code job she had left running unattended. On v2.1.208 the action was refused, and she suspected a broken install.

The refusal was intended. Her job was a background session, a conversation that runs without a terminal attached and appears in agent view (research preview). In v2.1.208, `/install-github-app`, the `/mcp` settings list, and its authentication actions were refused in background sessions with a message naming the alternative. In v2.1.208 only, the `/model` picker was refused the same way, and a typed `/model <name>` switched just that session instead of also saving the default model.

Later versions relaxed this. v2.1.213 allowed the GitHub and MCP commands while a terminal is attached. In v2.1.216, `/install-github-app` and the `/mcp` settings list, run with nobody attached, began showing the session under `Needs input`; attaching and re-running the command continued.